Shared chats is a list in Claude found at Settings > Privacy. It shows each chat the user has shared, together with the date and who has access to it. From this list the user can turn off sharing for any individual chat. It serves as a single place to review everything shared, alongside the share dialog that belongs to each chat on claude.ai.